**Troubleshooting: Claude Tag does not respond as expected in Slack**

These entries cover setup problems with Claude Tag, which is Claude working in a paired Slack workspace.

*Symptom: every mention and direct message gets a reply that Claude Tag has been turned off for the organization (Enterprise plan).*
The `Enable Claude Tag` switch is off. It sits at the top of the Claude Tag admin page, and on the earlier admin page it is labeled `Enable Claude Tag for your organization`. Launching Claude Tag turns the switch on, and an Owner can also turn it on.

*Symptom: instructions say to use `Enable Claude Tag in Slack`, and you are unsure which control that is.*
The name is ambiguous. When the Claude Tag docs place `Enable Claude Tag in Slack` at the top of the Claude Tag admin page, they are referring to the `Enable Claude Tag` switch described above. A separate switch that is actually named `Enable Claude Tag in Slack` appears on the Slack page, and it is not the one they mean.

*Symptom: Claude Tag does not answer in channels (Team plan).*
Check the organization's usage balance. On Team, Claude Tag gives no answers in channels until that balance is funded.

*Symptom: Claude Tag cannot reach a connected service.*
Confirm two network conditions. The service must be reachable from the internet, which is required of every service connected to Claude Tag. If the service limits access by source IP, its allowlist must include Anthropic's published egress range. An enterprise allowlist change can take days, so file the request as early as possible.